Organizations that have enabled HIPAA are one of the groups unable to use Claude's best-effort filter for files and email carrying blocked Microsoft Purview labels. Anthropic names them as included among the organizations without access, and points to a Help Center article for who can't use the feature, how to set it up, and what goes unchecked. The feature with these availability limits is sensitivity label blocking.